A team lead has a backlog of small chores, such as cleaning up experiment flags and triaging issues, and she wants to hand them off without briefing an assistant on each one. Notion built a task board on Claude Managed Agents that acts as an orchestrator for this kind of work. She creates a task and moves it to "ready to start," which invokes a Claude session. Claude picks up context from connected pages, the design system, API docs and product requirements documents. She isn't limited to one task either. According to Notion product manager Eric Liu, customers can kick off 30 or 40 jobs at the same time, and Notion's platform routes them to the right person for approvals. Liu compared it to working with Claude just like a colleague.